**Handing off independent tasks and checking back later in Claude Code**

Suppose you have several unrelated tasks and would like each to run in a background Claude Code session while you watch their status from one place. You dispatch the sessions yourself, intervene only in those that need attention, and are the sole recipient of their results. The screen built for this is agent view, currently a research preview. Running `claude agents` brings it up.